**Our integration test for Claude Managed Agents is flaky. It sends a prompt, subscribes, and waits for a status change that sometimes never comes. Is the event gone for good?**

It's gone from that stream, but you can still read it. Because the test subscribes after sending, there is a window in which the session emits events with nobody listening, and a fast status transition can fall inside it. The SSE stream never delivers events from before it opened, so the test waits for something that has already happened.

To see what was missed, list the session's events (`GET /v1/sessions/{id}/events`). In Python:

```python
history = client.beta.sessions.events.list(session_id=session_id)
```

To remove the flakiness, reorder the test so that it opens the stream first and sends the prompt second.